**Fast model doing the work, smarter model giving direction?**

*I'm new to Claude Platform and wondering if there's a built-in way to let a quick model handle a task while getting help from a stronger one along the way.*

That's what the advisor tool does. It pairs two models in different roles. The executor is the faster model, which carries out the task, and the advisor is a higher-intelligence model that provides strategic guidance. The guidance comes mid-generation, so the executor receives it while it's still producing its response.

Don't confuse it with the code execution tool, which gives Claude a sandboxed container for Bash commands and file operations. When what you want is direction from a more capable model during generation, the advisor tool is the feature that fits.